Two teams at a media company report different behavior on a flaky office network. Developers on one team get into Claude Code right away, apparently before the company's settings have downloaded. The other team, which connects through a Cloud gateway, sits waiting and is sometimes dropped back to the shell. The help desk analyst wants to know whether something is broken.

Both behaviors are expected when the managed setting `forceRemoteSettingsRefresh` is unset. Left unset or `false` (the default), the key allows developers to start a session before the fetch of server-managed settings succeeds. A Cloud gateway session is different: it waits even with the key unset, and it exits if the gateway can't be reached.

To make other sessions that fetch server-managed settings wait too, an administrator sets `"forceRemoteSettingsRefresh": true` in managed settings. Claude Code then exits if the fetch fails.